**Ten minutes and a long cleanup list**

Tomás, a freelance web developer, has a usage report from Claude Code showing many skills he never invokes, and ten minutes before a client call. His instinct is to go alphabetically.

A better order comes from the report itself. The `/skill-doctor` command (Claude Code v2.1.252 or later) shows what each skill, meaning each `SKILL.md` instruction file, costs in context, and it says where unused ones can be turned off. Among the skills it gives a turn-off location for, Tomás should start with those that have the highest context cost, because every listed skill adds to the context on every turn.

For a personal or project skill, one way to turn it off is the `skillOverrides` setting:

```json
{
  "skillOverrides": {
    "deploy": "off"
  }
}
```

Skills from plugins installed from a marketplace ignore `skillOverrides`, so Tomás manages those through `/plugin`.